A requirement stated at the beginning of a long learning conversation has to survive several phases: questions that probe what you know, the building of an interactive lesson, a workbook and a concept map, and whatever follow-up requests come afterward. Suppose the opening prompt says the workbook should use the real numbers in an attached hiring export. That instruction holds from the diagnostic through the finished artifacts and beyond, because precise instruction following over the whole sequence is how Claude Opus 5.5 behaves on this task.